The `"skills"` lock in Claude Code's managed setting `strictPluginOnlyCustomization` reaches further than skill folders on disk. It also blocks skills that come from MCP servers, when those servers were added by users, by projects, or through the `--mcp-config` flag. One exception applies: skills from claude.ai connectors continue to load while the lock is on.

```json
{
  "strictPluginOnlyCustomization": ["skills"]
}
```